`oauth.autoConnect` and `oauth.enterpriseManaged` are two options for remote entries of `managedMcpServers`, a Claude Desktop managed configuration key for MCP servers. Both were added in v20.10192.0 on 2026-12-29. `oauth.autoConnect` is the Windows option, and `oauth.enterpriseManaged` works with the organization's identity provider. Either one means that users don't have to press Connect. Claude Desktop doesn't load an entry that lacks what these options need.